**Where server-side fallback runs**

Server-side fallback has two supported platforms, and its status on both is beta. One is the Claude API. The other is Claude Models on Google Cloud (Anthropic managed). On these platforms, a Messages API request that a safety classifier declines can be rerun on another model inside the same call, provided that the request sends the `server-side-fallback-2026-07-01` beta. Apps on a platform outside this pair are pointed to client-side fallback, where the SDK does the retry.